A 14% higher market value is the gap suggested between companies that embrace digital transformation initiatives, code modernization being one such initiative, and companies that do not. The number comes from a study by Deloitte. Anthropic cites it in the "Financial impact" part of its Code Modernization Playbook to support the claim that code modernization can translate to financial gains.